**Q: One of our admins downloaded the results of an in-app Claude survey. Does that show up anywhere?**

Yes. The Compliance API's activity feed, `GET /v1/compliance/activities`, records a `claude_survey_responses_exported` activity when an organization admin downloads a survey's responses as a CSV file. `survey_id` tells you which survey was exported and is a tagged ID such as "srvy_01HX...". `response_count` is the number of submitted responses included in that export. The record also has an `actor` field.

To list only these downloads, filter by type:

```
GET /v1/compliance/activities?activity_types[]=claude_survey_responses_exported
```

A page can hold fewer than `limit` activities while `has_more` is `true`, so continue paging until `has_more` is `false`.